The Hanover Park plugin in the Claude marketplace, which connects Claude with a user's investment data in Hanover Park, provides 12 tools. Their exact names are:

```
get_capital_activity
get_fund_performance
get_investor
get_kpi_collection_status
get_kpi_values
get_portfolio_company
get_user_context
list_investors
list_portfolio_companies
get_management_fees
get_chart_of_accounts
get_profit_and_loss
```

Ten of the names begin with `get_` and two begin with `list_`.